**The structure of a quarterly estimated tax summary in the tax-season-organizer skill**

The tax-season-organizer skill belongs to Anthropic's Small Business plugin, which assists with business workflows but does not provide tax advice. Its quarterly estimated tax summary has eight sections, and their order is fixed: header, YTD (year-to-date) snapshot, self-employment tax, federal income tax estimate, total estimated annual liability, quarterly payment, safe harbor note, assumptions.

Calculation begins in the third section. Self-employment (SE) tax is figured on annualized net profit, which is multiplied first by 92.35% and then by 15.3%. The section also reports the half of the SE tax that is deductible.

The sixth section turns the year's total liability into the next payment. Payments already made are subtracted from the total, and the remainder is divided by the number of quarters still ahead. The owner sees the dollar amount due and the due date. A missed quarter is listed on its own catch-up line, apart from the next payment.

The seventh section is the safe harbor note, a reminder about how much the owner's payments should add up to. The target is 100% of prior-year tax. It rises to 110% if AGI (adjusted gross income) exceeded USD 150k.

The eighth section records what the figures rest on, as a bulleted list of every assumption. It names the bracket rate and the business structure. It states that state taxes are excluded and that the deductible SE half is included. It also lists the deductions that were not applied, namely home office, QBI (qualified business income) and depreciation.